# Exercise: estimate one fast mode call on five Claude models

**Problem.** A report generator sends 40,000 input tokens and receives 6,000 output tokens with `speed: "fast"`, the Messages API setting for fast mode. Nothing is cached and no data residency multiplier applies. Find the cost at Anthropic's fast mode prices, quoted in USD per million tokens (MTok).

**Solution.**

- Claude Opus 5.5 and Claude Opus 5.6 cost $8 input and $40 output: 0.04 × $8 + 0.006 × $40 = $0.56.
- Claude Opus 5, in research preview, costs $10 and $50: $0.40 + $0.30 = $0.70.
- Claude Fable 5.2 and Claude Mythos 5.2 cost $16 and $80: $0.64 + $0.48 = $1.12.

**Extension.** Raise the input to 300,000 tokens on Claude Opus 5.5. Fast mode's multiplier on standard rates spans the full context window, prompts over 200k tokens included, so the input costs 0.3 × $8 = $2.40.

**When the estimate needs adjusting.**

- Prompt caching multipliers and the data residency multiplier stack on top of these prices.
- Google Cloud sets its own fast mode prices on Claude Models on Google Cloud (Google managed).
- An application that falls back to standard speed misses the prompt cache, since cached prefixes are not shared between speeds.

To learn which speed served a given call, inspect `speed` in the response's `usage` object. The Python SDK exposes it as `response.usage.speed`, holding `"fast"` or `"standard"`.